"Email invitations within your parent organization" is a beta setting on Claude Enterprise plans for companies with several organizations under one parent organization. When an Owner turns it on, users can invite colleagues from those other organizations to an artifact, even with "Email invitations outside your organization" off. Colleagues aren't suggested as you type, so enter the full work address at a domain the company has verified. When only this setting permits invitations, the Invite option reads "Within your parent organization," and any other address is refused.